Coteach, a diagram plugin for K-12 math educators, is described in its Claude marketplace listing as useful for four kinds of work: lesson planning, worksheets, practice problems, and visual scaffolds. For the last category, the listing gives six examples of diagram types, namely number lines, tape diagrams, arrays, area models, coordinate planes, and fraction models. Because the list is introduced with "such as," these six are examples of scaffolds.